`SKILL.md` is the file that marks a skill inside a sandbox skill folder in Claude Managed Agents on Amazon Bedrock. A sandbox skill folder is a folder of skills for the session's sandbox, given as `BetaManagedAgentsSandboxSkillParams`. If the folder itself holds a `SKILL.md` file, the folder is one skill. Otherwise, each direct subfolder that holds a `SKILL.md` file is a skill.